**I believed going through Google Cloud meant losing Anthropic's request ID on responses. True for the Anthropic managed offering?**

No. When a call to Claude Models on Google Cloud (Anthropic managed) succeeds, the response carries a `request-id` header. This offering is the Claude API run by Anthropic and reached through your Google Cloud project, and reaching it that way doesn't remove the header from successful responses.

Look for the value among the HTTP response headers, under the exact name `request-id`. The statement covers successful responses, so any code that reads the header on every response should also cope with its absence instead of assuming it is always there.